**Q: The backdrop from my Claude Code mod vanishes every time I reload the mod or use `--resume`. Where should I be setting it?**

Set it in the mod's `session.start` hook. A backdrop is what a mod draws behind the conversation in the Desktop app's Code tab, and neither a reload of the mod nor `--resume` keeps it.

```javascript
on('session.start', async ($, e, next) => {
  await $.theme.set({ backdrop: { scene: 'night-sky' }, overrideColorScheme: 'dark' })
  return next(e)
})
```

This form of the call requires Claude Code v2.1.323 or later, so check your version first. The `scene` value is a name you choose for a backdrop that your own hook draws. Here, the mod's `ui.render` hook for the `Backdrop` component would draw the `night-sky` scene. The terminal doesn't draw backdrops.